Lev wants to add a second port to a Claude Tag network rule that already covers 443. His draft request lists only `[8443]`, on the assumption that the API will append it to what is there.

That draft would drop 443. In the beta Update Bundle Domain endpoint of the Claude API, the `match` object describes which requests a Bundle Domain (a Bundle's network rule) covers. It has four optional fields: `hosts`, `methods`, `path_patterns`, and `ports`. Each one is sent as the whole list, so Lev must include the values he wants to keep alongside the new one:

```json
{"match": {"ports": [443, 8443]}}
```

The three fields he omits remain unchanged, so there is no need to repeat the hosts, methods or path patterns. That freedom has a limit: when the same request changes `action`, it must send `ports`, `methods`, and `path_patterns`.